**Questions from a new platform administrator**

*Can I find our Claude rate limits from a script?*
Yes. Since April 24, 2026, the Rate Limits API has allowed administrators to look up configured rate limits programmatically, at both the organization level and the workspace level.

*Our developers use Claude Code to write Claude API integrations. How does Claude get current reference material?*
The Claude API skill supplies it. Released on April 29, 2026, it is an open-source Agent Skill containing up-to-date material for building on the Messages API and on Claude Managed Agents, Anthropic's managed agent harness. It spans eight languages and comes bundled with Claude Code. The files are also in the Anthropic skills repository at github.com/anthropics/skills, under `skills/claude-api`.

*We want Claude charges on our AWS bill. Can we still use batches, files and agents?*
Claude Platform on AWS, launched May 11, 2026, pairs AWS billing and IAM authentication with infrastructure run by Anthropic. Through native AWS endpoints you can use the Message Batches API, the Files API and Claude Managed Agents, along with the full Messages API, Agent Skills, tool use and code execution.

*An old internal tool still names Claude Haiku 3. Will it run?*
No. The model `claude-3-haiku-20240307` was retired on April 20, 2026, and each request to it now produces an error. Claude Haiku 4.5 is the recommended replacement. For teams on Amazon Bedrock, Haiku 4.5 was one of two models, with Claude Opus 4.7, offered self-serve in the Bedrock console when Claude in Amazon Bedrock opened to all customers on April 16, 2026.